**Adaptive thinking from a shell script, with no SDK**

Working in bash, or in a language that lacks an official Anthropic SDK, a developer can still have Claude Opus 5.6 think adaptively at high effort. It takes one HTTP POST carrying the API key, the version `2026-10-21` and a JSON content type. The target is the Messages API; `thinking` carries the type and `"display": "summarized"`, while `output_config` carries the effort.

```bash
response=$(curl -s https://api.anthropic.com/v1/messages \
  -H "Content-Type: application/json" \
  -H "x-api-key: $ANTHROPIC_API_KEY" \
  -H "anthropic-version: 2026-10-21" \
  -d '{"model":"claude-opus-5-6","max_tokens":16000,"thinking":{"type":"adaptive","display":"summarized"},"output_config":{"effort":"high"},"messages":[{"role":"user","content":"What is 18 * 64?"}]}')

echo "$response" | jq -r '.content[] | select(.type == "text") | .text'
```